**Q: Citations from connected systems can be long. I assume Claude trims off the id and page number to keep the /pre-meeting prep doc tidy in the Claude for Financial Advisors plugin?**

That assumption is mistaken. Under the pre-meeting skill, a citation in the prep doc always keeps its citation id and its page, and it always names the system it came from, so a reader knows which system to check the figure against and where to look. Claude carries the citation in the form the read gave it. If that form lacks the system's name, Claude adds it. The only part that may be shortened is the document's name.